Since Pavel put a logging script in front of the commands Claude Code launches, his local tool server no longer starts. The script's last line is `exec "$1"`, and the server's startup command has the form `npx -y <package>`.

Pavel set `CLAUDE_CODE_SHELL_PREFIX`, the command prefix that wraps shell commands Claude Code spawns, to a bare executable path. With `/path/to/logger.sh` as the value, each command runs as `/path/to/logger.sh '<command>'`. The wrapper therefore receives the whole command line as a single shell-quoted argument in `$1`. Treating `$1` as a bare executable path breaks stdio MCP servers that pass arguments, as his does.

The wrapper must re-evaluate `$1` with a shell:

```bash
#!/bin/bash
echo "$1" >> /tmp/claude-commands.log
exec bash -c "$1"
```